`autoMode.hard_deny`, `autoMode.soft_deny` and `permissions.deny` are among the Claude Code settings whose entries Claude can read in auto mode, where a classifier checks tool calls. For `autoMode.hard_deny` (actions blocked even when the user asks) and `autoMode.soft_deny` (destructive actions that user intent can clear), this covers user settings and managed settings. For `permissions.deny`, the tool-pattern blocks that run before the classifier, it covers user, project and managed settings. Claude can quote any of these rules, so they should hold no secrets.